A library is cataloguing a large backlog of scanned pamphlets with Claude on Amazon Bedrock's `bedrock-runtime` endpoint. Its developer sketches a pipeline that submits all the requests as one bulk job, asks Anthropic's API which models exist, and pulls spending figures into a dashboard.

That design leans on Claude API endpoints that are not available on `bedrock-runtime`. Five are unsupported: Message Batches, Models, Admin, Compliance, and Usage and Cost. The bulk job maps to Message Batches, the model lookup to Models, and the dashboard to Usage and Cost.

The Messages API is supported, so the pamphlets can be processed through regular message requests. For a record of what was sent and returned, Bedrock's invocation logging service logs prompts and completions.